**Five searches: ports, HS codes, company entities and addresses**

Ports, HS codes, company entities, addresses and Google addresses each give their name to a search tool: `network_search_ports`, `network_search_hs_codes`, `network_search_company_entities`, `network_search_addresses` and `network_search_google_addresses`. These five network search tools belong to the Flexport plugin. Its Claude marketplace listing counts searching logistics reference data among the things that the plugin helps users do.